**Case study: measuring an agent before it gains a tool**

A travel company runs an itinerary agent on Claude, and its developer plans to add a weather lookup tool. Adding a tool is one of the typical moments to build an eval, along with migrating to a new model and rewriting a prompt, because the developer needs to learn whether the change improved the app. She uses the eval-building command from the `claude-api` skill:

```
/claude-api build-eval quality of the itinerary agent's day plans
```

The words after the command state what she wants to measure, so the interview confirms them and continues.

Three pieces have to exist before there is an eval. There must be input examples, in this case trip requests. There must be a way to run the agent on each request. There must also be a way to grade each plan that comes back.

Getting there takes several decisions. Where will the inputs come from? What type of grader will score the outputs? What does "good" mean for a day plan? Which guardrails matter? The assistant offers a recommendation for each, and the developer accepts some and overrides others.

The work stops completely at two points. The assistant states the proposed inputs and waits for her approval, and it does the same for the grading method. These two sign-offs are always required, and nothing is built on either until she gives a clear yes. She approves the inputs at once. The grading method takes three rounds of discussion, so the assistant restates the final version in a single message and she confirms it again.